**Ten memos as a lesson in a lawyer's style**

Ten recent memos were the material from which Claude learned how one Anthropic lawyer formats his work and what usually goes into his product legal briefs. The lawyer was Mark Pike, the company's Associate General Counsel, whose approach Anthropic described in an article dated December 8, 2025. The analysis fed a Skill, a file of instructions and resources that Claude loads when a task calls for it. Capturing voice and writing style was one of Pike's two uses of Skills; the other was keeping workflows consistent, as with his marketing review skill.